**How do I add the wait tool to a Messages API request?**

*I want async tools on the Claude Messages API. What schema do I write for the wait tool?*

You don't write one. Async tools let your application answer a slow tool call immediately and send the real result later. The wait tool, which Claude calls when it has nothing else to do or say until a result arrives, is declared with just a type and a name. Put it in `tools` next to your custom tools:

```json
"tools": [
  {
    "name": "run_tests",
    "description": "Run the test suite of one package. A run takes minutes.",
    "input_schema": { "type": "object", "properties": { "package": { "type": "string" } }, "required": ["package"] }
  },
  { "type": "wait_20261101", "name": "wait" }
]
```

The model has to support async tools: Claude Opus 4.8 and newer models do, such as `claude-opus-5-6`. An older model returns a 400 error for a request with the wait tool. The feature needs no beta header of its own.